Next year's staffing proposal is due, and Tomás, who heads a logistics company's customer support department, has only a list of job titles. He suspects the list leaves out questions that his leadership will ask.

The org-planning skill in the human-resources plugin, from Anthropic's knowledge-work-plugins repository, frames planning along four dimensions that he can check his proposal against. Headcount asks how many people are needed, in what roles and by when. Structure covers reporting lines, span of control (how many direct reports a manager has) and team boundaries. Sequencing asks which hires are most critical and what the right order is. Budget covers headcount cost modeling and trade-offs.

His list of titles answers only the roles part of headcount. He still has to add numbers and dates, decide who reports to whom, rank the hires and cost them.